Tomás maintains the account-closure flow for an online language tutoring service built on Claude. When a learner clicks "close my account," several cleanup steps run in parallel, and he is unsure where the Anthropic-side record for that learner belongs in the sequence.

An end customer closing their account is exactly the kind of case that the Claude API's Delete User Profile endpoint, `DELETE /v1/user_profiles/{user_profile_id}`, is meant for. The order matters: the application should stop sending the profile's ID first, and only then delete the profile. Tomás therefore changes the parallel steps into a sequence. Step one makes sure no part of the tutoring service still sends that learner's `uprof_` ID. Step two issues the DELETE request for the same ID.